An analyst on the night shift at a retailer's security operations center spends his hours inside one vendor's defense console. He asked his manager whether getting Anthropic's Claude Mythos 5 model would mean leaving that console for a different product.

Anthropic addressed this on August 21, 2026. It said that Claude Mythos 5 was "coming soon to partners' cyber defense tools," and gave the reason as "so teams can work where they already do." The intent was for security teams to reach the model in the tools they were already using.

His manager noted the tense. On that date the partner availability was described as upcoming. What Anthropic announced as available that day was Claude Mythos 5 in its own product, Claude Security, in public beta, for security teams on Claude Enterprise plans.